How accurate can an AI agent get at answering business data questions, and what does it take? A data engineer at a retailer asks this before proposing a pilot to her director.

Anthropic's data team reported one figure in August 2026: it had enabled Claude to answer data analytics questions with about 95% accuracy. The team credited three primary artifacts. The first was a governed semantic layer, the source of the definitions that analysts use. The second was a set of skill files, markdown instructions encoding the team's analytical conventions. The third was an evaluation suite to measure performance. That earlier work centered on Claude Code, which Anthropic's data scientists and data engineers use as their primary development surface. The number is Anthropic's own claim about its internal setup.